A security lead at a logistics firm has three AI agents in production and wants to know how mature her team's understanding of their ordinary behavior needs to be. Anthropic's Zero Trust for AI agents guide treats this as baseline establishment: recording how an agent normally acts so that anomalies pointing to compromise or malfunction can be detected. It lays out three tiers. At Foundation, the team manually defines the behavior patterns it expects from each agent. At Enterprise, baselines are learned automatically from normal operations. At Advanced, baselines are refined continuously and drift is detected. Each tier strengthens the one before it rather than replacing it, and the guide names Enterprise as the level most organizations with significant deployments should target.